The "early victory problem" is Anthropic's term for a failure of the generator-verifier pattern, where one agent produces output and another evaluates it. The verifier is only as good as its criteria. Told only to check whether the output is good, with nothing further, it will rubber-stamp the generator's work. Anthropic says teams most often fail by implementing the loop without defining what verification means, which creates the illusion of quality control without the substance.